The `/design-system` command in Anthropic's Design plugin (knowledge-work-plugins repository) runs in one of three modes, chosen by the word that follows the command. The `audit` mode performs a full system audit, `document` writes up a named component, and `extend` designs a new component or pattern.

```
/design-system audit                    # Full system audit
/design-system document [component]     # Document a component
/design-system extend [pattern]         # Design a new component or pattern
```

The skill's argument hint reads "[audit | document | extend] <component or system>".